**How to configure Smart Embed for a Zoom Phone app**

These steps follow the environment variable reference in the Zoom Phone skill of the partner-built Zoom plugin for Claude, published in the anthropics/knowledge-work-plugins repository on GitHub. That reference lists the standard `.env` keys for Zoom Phone integrations, and Smart Embed settings are one of the areas it covers, next to OAuth credentials and webhook verification. Smart Embed is loaded in an iframe, and its configuration involves two variables and one setting outside the file.

1. **Set the allowed postMessage origin.** The variable `ZOOM_PHONE_SMART_EMBED_ORIGIN` is recommended, and the reference gives its exact value:

```bash
ZOOM_PHONE_SMART_EMBED_ORIGIN=https://applications.zoom.us
```

2. **Decide whether to override the iframe URL.** `ZOOM_PHONE_SMART_EMBED_URL` is optional and serves as an override for the Smart Embed iframe URL. If you set it, take the value from the Zoom Phone Smart Embed docs, where it is a path on `applications.zoom.us`.

3. **Configure approved domains in Zoom Marketplace.** The domains approved for Smart Embed are not an environment variable. They are set in the Marketplace app settings, so editing `.env` is not the way to add or change them.

The two variables both refer to `applications.zoom.us` but do different jobs. The origin variable holds the bare origin `https://applications.zoom.us` and is recommended, while the URL variable holds an iframe address and is only an optional override.